# Worked example: provisioned Bedrock capacity first, Anthropic API last

A team running the Claude apps gateway holds an Amazon Bedrock provisioned-throughput allotment for Claude Opus 4.8 and wants it used up before anything else. The gateway tries the providers under `upstreams` in `gateway.yaml` in listed order, so the chain is written top to bottom:

```yaml
upstreams:
  - name: bedrock-pt
    provider: bedrock
    region: us-east-1
    auth: {}
  - name: bedrock-od
    provider: bedrock
    region: us-west-2
    auth: {}
  - name: bedrock-acct2
    provider: bedrock
    region: us-east-1
    auth:
      aws_access_key_id: ${ACCT2_AKID}
      aws_secret_access_key: ${ACCT2_SK}
  - name: anthropic-fallback
    provider: anthropic
    auth:
      api_key: ${ANTHROPIC_API_KEY}

models:
  - id: claude-opus-4-8
    label: Claude Opus 4.8
    upstream_model:
      bedrock-pt: arn:aws:bedrock:us-east-1:111111111111:provisioned-model/abcdef
      bedrock-od: us.anthropic.claude-opus-4-8
      bedrock-acct2: us.anthropic.claude-opus-4-8
      anthropic-fallback: claude-opus-4-8
```

Three entries use `provider: bedrock`, so each needs its own `name:`. Those names are also the keys of `upstream_model:`, the map that gives every upstream its ID for the model.

Only `bedrock-pt` is mapped to the provisioned-throughput ARN. The two other Bedrock entries keep the on-demand ID, so provisioned capacity is exhausted before a request fails over to on-demand in `us-west-2`.

`bedrock-pt` and `bedrock-od` use `auth: {}`, the default credential chain, which resolves to the pod's identity. A second AWS account takes a separate upstream, and `bedrock-acct2` reaches it with explicit keys. The alternatives are adding `assume_role`, which provides short-lived credentials, or setting a bearer token in `auth:`.

The gateway advances one step on each response that fails over, ending at `anthropic-fallback`. A request served there has left Bedrock for the direct Anthropic API, and a different agreement, geography, and set of terms governs it. The same holds for failover between cloud providers.